The four-breakpoint limit on a Claude API request counts markers, not their combined effect. In a batch action of the computer use or browser use toolset, `cache_control` is accepted on any member `tool_use` or `tool_result` block of the turn, and it takes effect at the end of that batch. Several markers in the same batch therefore behave as one prompt caching breakpoint, while each still uses up one of the four allowed. Place at most one marker in any turn.